**The resumable tau2-bench sweep runner**

The sweep runner in Anthropic's eval-audit-and-sweep skill ("Picking the Right Model" workshop) must be resumable, because the Bash tool's hard 10-minute timeout may stop it. If the timeout fires, the instruction is to just relaunch it. A cell, meaning one model, thinking and effort configuration, is "done" only when its results file contains the expected number of simulations. A relaunch therefore skips finished cells, reruns partial ones and picks up where it left off without re-paying for completed work.